**`mcp-proxy` and its server certificate**

`mcp-proxy` is the proxy in the Claude Enterprise MCP tunnel stack. It needs a server certificate issued by a certificate authority (CA) that the tunnel trusts. The stack includes a setup component that can create both the CA and the server certificate. That component then adds the CA through the tunnel certificate API, which is in beta, using a setup token that an Owner creates in claude.ai.